**Getting Claude's answer as a Rust struct**

*I'm extracting orders from text and currently ask Claude nicely for JSON, then deserialize by hand. Does the Anthropic Rust SDK offer something firmer?*

Use structured outputs through `parse()`. With the `schemars` Cargo feature of the Anthropic Rust SDK (beta) enabled, `client.messages().parse::<Order>(params).await?` makes Claude answer with JSON matching your type and deserializes it for you. The type derives `serde::Deserialize` and `schemars::JsonSchema`, and the typed value comes from `reply.parsed_output?`.

```rust
// cargo add anthropic schemars serde --features anthropic/schemars,serde/derive
#[derive(serde::Deserialize, schemars::JsonSchema)]
struct Order {
    product: String,
    /// Unit price in dollars
    price: f64,
}

let params = MessageCreateParams::builder()
    .model(Model::ClaudeOpus5_6)
    .max_tokens(1024)
    .messages([MessageParam::user("Extract the order: one notebook for $4.50")])
    .build();
let reply = client.messages().parse::<Order>(params).await?;
let Order { product, price } = reply.parsed_output?;
```

Note that `parsed_output` is a field, read with `?` and no parentheses.